**Q: I'm new to administering Claude Enterprise. When I look at a single item in the security center, what will it actually tell me? Just pass or fail?**

You get more than a verdict. The items on that page are called security controls, and for each control the security center shows four things:

- the current value in your organization
- the recommended value, where there is one
- whether the control passed
- where to change the setting

Recommended values come from Anthropic's recommended configuration, and not every control has one. The pointer to where a setting is changed matters because the security center is view-only. You make the change on that setting's own page in Organization settings.